One tool server keeps breaking builds at a regional office of an engineering firm. Marek, the local admin, can edit only the policy file on the office machines, while headquarters controls the higher-ranked policy from claude.ai. He assumes his file is ignored and plans to email developers asking them to stop using the server.

Claude Code lets him block it himself. An entry in `deniedMcpServers` applies from any admin source, meaning remote settings, an MDM or OS-level policy, or a managed settings file, even when that source is not the one Claude Code selected. A `true` for `disableClaudeAiConnectors` works the same way:

```json
{
  "disableClaudeAiConnectors": true
}
```

Marek adds the MCP server to `deniedMcpServers` in `/etc/claude-code/managed-settings.json` on the office's Linux machines. Both keys apply this way only on Claude Code v2.1.273 or later. The user-writable HKCU registry doesn't count as an admin source.